**Autonomous decisions of the MCP Filesystems Working Group Leads**

WG Leads, the heads of the Model Context Protocol (MCP) Filesystems Working Group, make three kinds of decisions autonomously. They settle meeting logistics and scheduling, they prioritize proposals within the group, and they triage and close the MCP proposals known as SEPs when those are in scope. The third power carries a condition that the first two do not: SEP triage and closure require a documented rationale.